**We turned off third-party analytics in our organization's Claude settings. That means the Claude for M365 add-in sends nothing back, right?**

No. For users signed in with a Claude account, the setting stops error reports and most usage events, but these continue:

* A small set of usage events, which carry no conversation content, file contents, or file names.
* Feature-flag requests, and the feature variants sent directly to Anthropic.
* The identifiers on model requests.
* Traces, logs, and metrics sent to Anthropic, other than crash log records.
* Session records sent to Sentry before the add-in has loaded your organization's settings. They count sessions and crashes, can include the user's account ID, and are each sent with the browser's user agent string.

The setting doesn't apply to members managed from the Enterprise Admin Console.